Before switching an interior-design assistant to a different Claude model, a developer searches for the setting that makes its runs inspectable. He also wonders whether changing models will take away the timeline and transcript view in the Claude Console.

There is no setting to find. That view is the session viewer, and it is always on for Claude Managed Agents. It is in beta on every model, so the choice among supported models doesn't affect it. The same status holds on both platforms where Managed Agents is offered, the Claude API and Claude Platform on AWS.

What the developer's code does need is the beta header that Managed Agents requires:

```text
managed-agents-2026-04-01
```

Access to the viewer depends on role, as only Developers and Admins can use it. They open it by selecting a session at `platform.claude.com/sessions`.